**Setups that don't fit registration through the Agent Proxy**

Suppose a lifecycle hook, wrapper script, or service decodes the Claude Code session token, verifies or exchanges it, checks its format, or sends it straight to the Anthropic API. Other setups strip the `Authorization` header, let sessions launch their own runners, leave the runner unable to reach the self-hosted Agent Proxy, or have only a wrapper script trusting the proxy's certificate authorities. Each of these is a case for registering the self-hosted runner directly with Anthropic. Without a need of this kind, the runner should go on registering through the proxy.